**New to this: do I have to touch TLS certificates when I add another MCP server to our Claude Enterprise tunnel?**

That depends on the kind of server certificate the tunnel's proxy uses. Each route, the line that maps a name to an internal MCP server, brings a new hostname, and the proxy's certificate must cover it.

A wildcard certificate covers the new hostname already, so you have nothing to change. The certificate produced by the tunnel's setup component is an example of a wildcard one. If your proxy uses any other kind, renew it with a certificate that covers the new hostname as well as the existing ones. Make this check first, before mapping the name to the server, on each cluster or host that runs the tunnel stack.